**Q: Auto mode classifier in Claude Code: do I pay for its tokens? I'm on Max.**

No, not since August 7, 2026. Auto mode in Claude Code routes each tool call through a classifier that screens for harmful actions, and that check uses a small number of extra tokens per tool call. Anthropic refers to those tokens as classifier overhead. Effective August 7, 2026, the day it announced auto mode as the coming default, Anthropic stopped charging Claude Code users on Pro, Max, Ultra, and Team plans for that overhead. Max is on the list, so the classifier's extra tokens are not billed to you.